# How to trust a subfolder for a Claude Code Remote Control session

When `claude remote-control` serves a directory and you start a Remote Control session in one of its subfolders, Claude Code checks whether you trusted that subfolder or its repository. If you trusted neither, the session handles project configuration as `claude -p` does in a folder that was never trusted.

One visible effect concerns subagents. Inline `mcpServers` declared in the frontmatter of a subagent from the repository, or from an `--add-dir` directory, go unused until the folder is trusted. The same is true in `claude -p` and SDK sessions, and in an interactive session where only a parent folder is trusted, which offers no dialog for them.

To grant trust by hand:

1. **Review the project.** Trusted files can run commands on your computer, so in a repository you didn't write, read every `.claude/` folder and `.mcp.json` file first.
2. **Find the key.** Claude Code prints the exact key in the debug log line for a skipped inline MCP server or subagent hook. It also appears in the stderr warning for skipped allow rules and in the `headersHelper not run` line.
3. **Check the path.** Inside a repository the path is the repository root. Outside a repository it is the folder itself.
4. **Edit `~/.claude.json`.** Set `projects["<path>"].hasTrustDialogAccepted` to `true`, keeping the file's other contents:

```json
{
  "projects": {
    "/home/dev/served/api": {
      "hasTrustDialogAccepted": true
    }
  }
}
```